# Troubleshooting: Unexpected Endings in the Beta Messages API

These entries cover requests to the beta Messages API (`POST /v1/messages`) that stop early or fail.

**The text stops short and `stop_reason` is `"stop_sequence"`.**
The model encountered one of the custom strings in the request's `stop_sequences` array. The response field `stop_sequence` contains the string that matched. Remove or change that string if the stop was unintended. A turn that completes naturally reports `"end_turn"`.

**The request ends in `timeout_error`.**
It was still running when `server_timeout_minutes` was reached. Enabling `resumption` changes this ending to `stop_reason: "server_timeout"`, and the client's own timeout can then be set to the same value. The change does not apply when the request has no new output or when the server cannot stop it cleanly.

**A partly written block is absent from `content`.**
This is expected with `resumption: {"type": "enabled"}`, which pauses the turn at a limit. Responses that stop at `max_tokens`, the server timeout, `pause_turn` or a refusal omit any incomplete block. Look at `stop_details.resumption` to learn whether a token continues the turn.

**No continuation token is ever returned.**
`resumption` defaults to `{"type": "disabled"}`, which ends the response at a limit without a token.

**A 400 error appears after earlier messages were edited.**
One cause is a thinking block in `messages` that failed the conversation check, either because the messages before it changed or because it came from a different conversation. The default `prefix_mismatch_behavior` is `"error"`. To proceed without the failing blocks, send:

```json
{
  "thinking": {
    "type": "adaptive",
    "block_binding": {"prefix_mismatch_behavior": "drop_block"}
  }
}
```

Each removed block is reported in `input_transformations`.